**Q: So my program had a test suite going in the background for Claude, and it quit before Claude reported anything. No exception, no failed request. Can a normal response do that?**

It can. Some Claude Messages API stop reasons (why Claude stopped responding), such as `max_tokens` and `refusal`, end an async tool loop early. Your application needs to handle them. For `max_tokens`, raise `max_tokens` in the request and run again.

Background calls may still be running at that point, so clean up whenever the loop stops. Add unsent final results to `messages`, stop the remaining work, and end each running call with a `failed` result. In Python, with `run_loop` as your loop and `end_running_calls` as your cleanup:

```python
try:
    run_loop()
finally:
    end_running_calls()
```

The cleanup sends no request. To continue the conversation later, save `messages` right after it.